**Agent Proxy and code in the sandbox**

Agent Proxy, the network boundary around a Claude Tag sandbox, applies its rules to code that Claude runs there, such as `curl` or a `fetch` call. The request is blocked unless its host is allowed by one of the allow layers: a credential's allowed websites, an allowed domain entry, or the environment's network access setting. Claude's built-in fetch tool is a different case: in an Anthropic-hosted environment, pages it opens follow the environment's network access setting, and domain entries, blocked domains, and connectors don't apply.